**The SDK's share of computer toolset safety**

The computer toolset in the Claude Python and TypeScript SDKs (beta) comes with five safety steps, and the SDK applies exactly one. It gates actions that have real effects, using the `confirm` approval callable you pass in. The remaining four fall to your driver, which operates the desktop, and to your deployment: isolating the desktop, keeping terminals, run dialogs and launchers off it, refusing input it shouldn't honor, and treating what's on screen as untrusted.